`/claude-api migrate`, the `claude-api` Agent Skill's subcommand for moving code to a newer Claude model, looks at prompts as well as API calls. Its prompt-behavior tuning step flags prompts that might behave differently on the target model. Four kinds are flagged: length-control prompts, tool-triggering prompts, subagent prompts and instruction-following prompts.